The scoring guide for Anthropic's Life Sciences AI Adoption Index, a self-assessment done before first AI pilots, turns a total score into a recommended starting move. A total of 30 to 48 points indicates high readiness and calls for a comprehensive program with multiple pilots across functions. With 16 to 29 points, moderate readiness, the advice is three to five strategic pilots while addressing foundational gaps. At 8 to 15 points, building readiness, the organization should secure executive sponsorship and establish governance before launching one or two narrow pilots.